**The Artifact tool in Claude Code: reading uploaded files**

The Artifact tool in Claude Code gained another way to read an uploaded file in version 2.1.327 (November 17, 2026): it accepted the address that the artifact's page shows for the file. The release did not make every form work. Other forms still failed, and most of those failures came with a message saying to read uploads one per call, by id.